# Troubleshooting: "I Have Been an MCP Member for Six Months and Am Not a Maintainer"

**Situation.** A contributor to the Model Context Protocol (MCP) project has held the Member role for six months and expected to move up to Maintainer.

**Cause.** SEP-2148 (MCP Contributor Ladder, created 2026-01-15, status Final) treats minimum timelines as floors. Reaching one opens the door to consideration and confers no right to the role. The minimums exist for security and trust-building: trust comes from behavior shown over time, rapid privilege escalation raises security risk, deep understanding of the project takes sustained engagement, and behavior patterns show up only over longer periods.

**What to check.** Time is one part of one item on the Maintainer nomination checklist. The full requirements are:

- Member for 6+ months, with sustained, high-quality contributions
- Links showing leadership in a Working Group, an Interest Group, or significant initiatives
- Evidence of representing MCP's interests above those of an employer or organization
- Deep understanding of MCP's vision, roadmap, and design principles
- Security and governance onboarding, either completed or scheduled

The nomination also has to name the nominee, a specific scope area, and a sponsor who is a Maintainer or Core Maintainer. Core Maintainers must then approve it.

**Related case: fewer than six months.** A strong candidate who has not reached the minimum can advance early only through an exception. SEP-2148 allows one only with explicit Core Maintainer approval and a documented rationale, so a sponsor's enthusiasm alone is not enough.